Semrush Skills - Automations.app is a plugin listed in the Claude marketplace at claude.com/marketplace/plugins/semrush-skills-automations-app. According to its listing, the plugin plans Semrush SEO (search engine optimization) workflows in eight areas: keyword research, competitor analysis, technical audits, rank tracking, backlinks, content optimization, reporting, and API cost review. An "Add to Claude" link appears on the listing page.